**I'm new to hookify and a bit rusty on regular expressions. I want rules that catch risky shell commands, and maybe package installs too. Are there patterns I can start from?**

Yes. The `/hookify` command file in the hookify plugin gives sample patterns for rules on the `bash` event, which matches Bash tool commands. For dangerous commands it suggests:

```
rm\s+-rf|chmod\s+777|dd\s+if=
```

The `|` separates alternatives and `\s+` stands for one or more whitespace characters, so this one pattern catches `rm -rf`, `chmod 777` and `dd if=`. To match specific tools, the same file suggests:

```
npm\s+install\s+|pip\s+install
```

That second pattern covers `npm install` followed by whitespace, and `pip install`. Either one goes in the `pattern` field of the rule's frontmatter, alongside `event: bash`.